# Claude Code in GitLab CI/CD: questions from a new maintainer

The answers below apply to Claude Code for GitLab CI/CD, a beta integration that GitLab maintains.

**How does Claude learn our coding standards?**
Put a `CLAUDE.md` file in the repository root and describe your standards, review criteria and project-specific rules there. Claude reads the file when it runs, and the changes it proposes follow those conventions.

**Can the API key go in `.gitlab-ci.yml`?**
No. That file is part of the repository, and neither API keys nor cloud credentials should ever be committed. Use GitLab CI/CD variables every time. For the Claude API, create `ANTHROPIC_API_KEY` as a masked variable and protect it if needed. On Amazon Bedrock or Google Cloud's Agent Platform that key is not used, and provider-specific OIDC is the preferred route where possible, since it involves no long-lived keys.

**What will we pay for?**
There are two items. Jobs occupy your own GitLab runners and spend compute minutes, and your GitLab plan's runner billing has the details. Each interaction with Claude also uses tokens, based on how large the prompt and the response are. The token count differs with the complexity of the task and the size of the codebase.

**How do we keep spending down?**
Phrase `@claude` comments precisely so no turns are wasted, for example:

```text
@claude suggest a concrete approach to cache the results of this API call
```

Choose sensible values for the `--max-turns` CLI flag, which limits back-and-forth iterations, and for GitLab's job `timeout` keyword, which limits total job time (`timeout: 30m`, for instance). Capping concurrency keeps the number of parallel runs under control.